Yuki built a contract viewer that previews any PDF the agent opens. After an upgrade the previews went blank: her code looked for the file in a separate `user` message following the tool's result, and that message no longer came. The viewer uses the Claude Agent SDK for TypeScript, whose Read tool handles the PDFs. Version 0.3.243 changed Read tool PDF results so that the `document` block arrives inside the `tool_result` content instead of as a separate `user` message after it. For reads that use `pages`, the page `image` blocks arrive inside the `tool_result` content in the same way. Yuki updates her parser for 0.3.243 and later to look inside `tool_result` for a `document` block or for `image` blocks.